The performance-report skill in Anthropic's Marketing plugin defines a continuous optimization cadence, a schedule of recurring marketing tasks. Its three shortest intervals are these:

- **Daily**: monitor paid campaigns for budget pacing, anomalies and disapproved ads.
- **Weekly**: review channel performance, pause underperformers and scale winners.
- **Bi-weekly**: refresh ad creative and test new variants.